An IT administrator gets two tickets from developers who use Claude Code in VS Code: one can't speak prompts into the microphone, and another can't load the list of cloud sessions. The company network routes traffic through a proxy that inspects encrypted connections.

Both tickets can share one cause. When a proxy inspects TLS traffic, voice dictation and the **Cloud** tab of the Claude Code VS Code extension can fail until Claude Code trusts the proxy's certificate.

To check, the administrator asks each developer to run **Claude Code: Show Logs** from the Command Palette, which opens the extension log. Behind such a proxy the log can contain:

```
an authority that Claude Code does not trust
```

The remedy is to give Claude Code the proxy's root CA certificate through the `NODE_EXTRA_CA_CERTS` variable, on extension version 2.1.307 or later.